Marek, a backend developer on Claude Max, used to postpone his batch scripts until evening. He worried that running Claude from a shell script would use up the allowance he needed for chatting and hands-on coding during the day.

Starting June 15, 2026, he no longer needs that schedule. His scripts call `claude -p`, the non-interactive mode of Claude Code, and neither `claude -p` usage nor Claude Agent SDK usage counts toward a Claude plan's usage limits from that date. The subscription limits themselves are the same size as before, and they stay reserved for interactive use of Claude Code, Claude Cowork, and Claude. For the scripted work, eligible Pro, Max, Team, and Enterprise users can claim a separate monthly Agent SDK credit through their Claude account.